A timestamp with no UTC offset is refused by the Compliance API's local session list (local sessions are those running on users' machines). The 400 `invalid_request_error` reads `created_at.gte: Input should have timezone info`. Writing the offset explicitly avoids it, either with a trailing `Z` as in `2024-03-01T00:00:00Z` or numerically as in `2024-03-01T00:00:00+00:00`. This form, RFC 3339 with an explicit offset, is the one to use for the `created_at.*` and `updated_at.*` filters across the Compliance API on Claude Platform.